**Claude Code Base Action: API keys belong in secrets**

The README of the Claude Code Base Action (`anthropics/claude-code-base-action`), the GitHub Action for running Claude Code in workflows, warns: "Never commit API keys directly to your repository! Always use GitHub Actions secrets." It contrasts a literal key, which is exposed, with a reference to a stored secret in the `anthropic_api_key` input:

```yaml
# ❌ WRONG - Exposes your API key
anthropic_api_key: "sk-ant-..."
```

```yaml
# ✅ CORRECT - Uses GitHub secrets
anthropic_api_key: ${{ secrets.ANTHROPIC_API_KEY }}
```